Log lines about an accepted connect token don't prove that a Claude Enterprise MCP tunnel has a correct domain and certificate, so send a real request through it. Ask an organization member to sign in by clicking **Connect** on the connector in their claude.ai connector settings, then to have Claude use one of its tools. No more than 2 minutes later, look for `request completed` in the `mcp-proxy` log. This procedure is the tunnel's tool call test.